**Streamed `tool_use` input is unrepaired**

The `tool_use` input in the Claude Agent SDK message stream is the raw shape the model emitted. Before executing a call, Claude Code repairs some close-but-incorrect key names, mapping `id` or `task_id` to `taskId` and `active_form` to `activeForm`. The stream doesn't reflect that repair. Read the fields of `TaskUpdate`, the tool that changes a todo's status, defensively instead of assuming the canonical name is present. In TypeScript:

```typescript
const input = block.input as { taskId?: string; id?: string; task_id?: string; status?: string };
const taskId = input.taskId ?? input.id ?? input.task_id;
```